`search_by_eligibility` is a screening tool in the ClinicalTrials.gov connector for Claude. Clinical research coordinators use it to find trials that match specific demographic and clinical criteria, such as age and sex. It also supports keyword searches within the text of a trial's inclusion and exclusion criteria, so a coordinator can look for terms like "BRCA mutation", "HbA1c > 8%" or "ECOG 0-1".